A parent paying for a teenager's study apps asks whether practicing with AI-made quizzes goes along with better results, or just more screen time.

Notability's own analysis of Notability Learn, its Claude-powered study layer, found several patterns. Students who use Learn, viewing summaries and answering questions, stay with the app longer. They spend 90% more time in Notability. Their quiz accuracy also climbs the more they study with it.

Notability's team attaches a caution to these findings. Senior Engineer Matt Todd noted, "Students who reach for Learn are already more motivated than the average note-opener." The parent should read the numbers with that in mind: they come from Notability's analysis of its own users, and the students who choose Learn start out more motivated than most.